Finding one part of an engineering workflow that could be automated, or even dropped altogether, was the last task put to engineering leaders in a Code w/ Claude SF 2026 talk on running an AI-native engineering org. The speaker who closed on that challenge was Fiona Fung, the Director of Engineering for Claude Code and Claude Cowork, whose talk described how her team's processes and structure changed once agentic coding became its default way of working.